**My boss is nervous about "autonomous AI" touching revenue. In the Claude for commerce blueprint, what's the biggest thing either agent can finish with no human involved?**

Neither agent completes a consequential write alone. The customer-facing shopping agent reaches your systems through one backend interface, and that interface has no method for placing an order or moving money. It can fill a cart, but the purchase goes through your own checkout, where the customer confirms a staged summary.

The merchant agent, which assists the people running the store, can only propose. A price change, listing update, inventory action, promotion, or campaign becomes a staged change, and it takes effect once a person approves it outside the conversation. Typing an approval in the chat doesn't count.